Reliable knowledge cutoff, the date through which a model's knowledge is most extensive and reliable, splits four current Claude models into two pairs. Claude Opus 5.6 and Claude Sonnet 5.6 have a cutoff of October 2026. Claude Fable 5.2 and Claude Haiku 5.5 have a cutoff of June 2026, four months earlier.